**Equal scores from an older and a newer variant**

Two versions of a Claude-powered app sometimes finish level when scored against a fixed eval. A developer comparing `v4` with `v6` and finding no difference in score still has to choose one to go forward with. The `/claude-api hillclimb` workflow chooses `v6`, since it came from the more recent round. This default is its rule for ties: prefer the later round.